**Moving from `InvokeModel` to `Converse` on Amazon Bedrock. Does `user_profile_id` stay where it is?**

No, it moves one level down. The user profile ID attributes a Claude request to an end customer, and the two operations expect it in different spots of the body. Both fragments below omit the other fields.

`InvokeModel` takes it at the top level:

```json
{
  "user_profile_id": "uprof_011CZkZCu8hGbp5mYRQgUmz9"
}
```

`Converse` takes it inside the `additionalModelRequestFields` object:

```json
{
  "additionalModelRequestFields": {
    "user_profile_id": "uprof_011CZkZCu8hGbp5mYRQgUmz9"
  }
}
```

The `anthropic-user-profile-id` header is no substitute, because Amazon Bedrock doesn't read it. With either operation, leave the ID out of Claude Opus 4.1 requests, which can fail with a `400` if they carry it.